The monthly cleanup in an Enterprise Frontier Safeguards (EFS, beta) customer-owned Amazon S3 bucket searches `media/` for objects that Anthropic no longer tracks. An interrupted or repeated write can produce such objects. The cleanup doesn't guarantee their removal and can leave them in place. They stay encrypted while they remain, and none of the lifecycle rules in the bucket's setup files deletes them.